A network timeout interrupted Hana's nightly script halfway through taking a bot account out of several workspaces at her game studio. She doesn't know which removals went through, and she has started building a log of finished steps so that a rerun won't fail on repeats.

That log isn't needed to avoid repeat errors. The Claude API's Remove Workspace From Service Account endpoint, `DELETE /v1/organizations/service_accounts/{service_account_id}/workspaces/{workspace_id}`, is idempotent, meaning that repeating the call is safe: it returns 200 even if the membership was already removed. Hana can rerun the whole list with her `org:admin` OAuth access token (Admin API keys are not accepted).

Two exceptions matter when she reads the results. Archived workspaces return 400, and a DELETE against the implicit default-workspace membership returns 200 while leaving that membership in place.